**Exact-name matching in the Claude Code HIPAA settings example**

The denies in the HIPAA settings example from the anthropics/claude-code GitHub repository match exact names. As shipped, that leaves several spellings uncovered: a relocated `XDG_CONFIG_HOME`, npm's `npm_config_` variables, and pointer variables such as `NPM_CONFIG_USERCONFIG` or `NETRC`. Before deploying the Claude Code settings file, an organization is told to cover the spellings its developers use.